A team's way of writing up diligence findings, meaning its section structure, severity scheme, finding format, depth and addressee, is read by Claude from one prior issues memo. Its way of requesting documents, meaning category structure, standard carve-outs and any stated materiality thresholds, is read from the diligence request list. Anthropic's corporate-legal plugin in the claude-for-legal repository directs Claude to pull out these items during the M&A module of its cold-start-interview skill.